**Can Claude Code use one prompt cache lifetime for my main conversation and a different one for everything else?**

Two environment variables split the choice. `CLAUDE_CODE_PROMPT_CACHE_TTL` chooses the prompt cache TTL (time to live) for the main conversation, and `CLAUDE_CODE_SUBAGENT_PROMPT_CACHE_TTL` chooses it for requests outside the main conversation.

Both take precedence over `ENABLE_PROMPT_CACHING_1H`, the variable that requests a 1-hour TTL instead of the default 5 minutes when set to `1`. So if you have enabled the 1-hour TTL and also set one of the two separate variables, the separate variable wins for the requests it covers. When deciding where the longer lifetime is worth having, remember that 1-hour cache writes are billed at a higher rate.